Keeping an organization's Claude inference inside the United States is possible on the Claude Enterprise plan. Inference here refers to the model processing requests and generating its output. The feature that confines this work to the US is named US-only inference, and it is among the security additions that Enterprise makes to the Team plan's feature set.